An analytics script at a concert-ticketing company flattens each notification from Claude Managed Agents into one row by merging nested keys upward. Afterward the `id` column is full of values starting with `session_`, and the duplicate filter discards separate events from the same session.

Two fields with one name collided. A Managed Agents webhook body includes both:

```json
{
  "id": "whe_9d5c1f7e...",
  "data": {
    "id": "session_01XYZ...",
    "session_id": "session_01XYZ..."
  }
}
```

This excerpt omits the remaining fields. The top-level `id`, prefixed `whe_`, identifies the event, survives retries unchanged, and is the key for deduplication. The nested `data.id` holds a resource ID, here the session's, and is deprecated. The script should keep the outer value in its own column for the duplicate filter, drop `data.id`, and record the session from `data.session_id`.